The `vault.*` and `vault_credential.*` webhook families in Claude Managed Agents each report creation, archival and deletion. For the vault they are `vault.created`, `vault.archived` and `vault.deleted`. For a credential inside a vault they are `vault_credential.created`, `vault_credential.archived` and `vault_credential.deleted`. The families are linked. Deleting a vault fires `vault.deleted` and, in addition, one `vault_credential.deleted` for each underlying credential. `vault_credential.archived` likewise fires in two cases: the credential was archived directly, or it was archived through archival of its vault.